Tomasz supports a backend team whose members use the `aws` command line every day. They want Claude on their desktops to authenticate the same way their other AWS work does, and Tomasz wants CloudTrail to identify each developer.

The named profile approach in Claude Desktop on 3P fits developers who already use the AWS CLI with Amazon Bedrock. Tomasz sets `inferenceBedrockProfile`, and CloudTrail gets per-user identity. This approach does have per-device prerequisites: every machine needs AWS CLI v2 and a pushed `~/.aws/config` file. Tomasz can distribute that AWS config file to the devices directly. When a developer's session expires, the app runs `aws sso login` on the developer's behalf.